# Launch checklist for a product that uses Claude web search in several ways

Consider a news-monitoring product with three parts: a live assistant on the Messages API, a research agent on Managed Agents, and a weekly digest produced with the Message Batches API. All three use Claude's web search tool to read current web content. Each part has its own item to confirm.

**The agent: expect search to be active.** In Managed Agents, web search belongs to the agent toolset and is on by default as soon as the toolset is added. Put domain lists and `user_location` on the toolset's `web_search` entry. Leave out `max_uses`, `citations` and `cache_control`, which Managed Agents does not offer for this tool.

**The digest: allow extra time.** Batch requests can include the web search tool, at the same price per call as regular Messages API requests. The Batches API throttles web searches per organization to protect shared capacity, and a big, search-heavy batch might finish later as a result.

**Capacity: know the limit.** The Claude Console lists the organization's web search rate limit on its Rate limits page (platform.claude.com/spending/rate-limits). The way to ask for more is to contact sales from that page.

**The live assistant: record the tool version.** On `/v1/messages`, web search is eligible for HIPAA readiness and for zero data retention (ZDR), where restrictions apply to Covered Models. The newer versions are an exception. `web_search_20260209` and later use dynamic filtering, meaning that Claude filters results with code, so by default they are not eligible for Legacy ZDR, EFS ZDR or HIPAA readiness. This setting on the tool switches dynamic filtering off:

```json
"allowed_callers": ["direct"]
```